A bakery's ordering line on Claude Opus 4.6 parses customer messages into JSON orders all day, every day. The developer heard that the speedup for a repeated output format lasts one day and started writing a midnight script to "renew" it.

That script isn't needed while orders keep arriving. With structured outputs on Claude 5.5 and earlier models, the API compiles the JSON schema into a grammar and caches it automatically. The 24-hour lifetime is measured from the most recent use of the grammar, not from the moment it was compiled. An order at 4 p.m. keeps the grammar cached until 4 p.m. the next day, and each later order pushes that time forward. If the bakery closes for a long weekend and more than 24 hours pass without a request, the cached grammar has lapsed.